`--fork-session` tells Claude Code to start a copy of a conversation on purpose when you launch it in the background with `claude --bg`, and it omits the `note:` line that otherwise explains why the conversation couldn't continue in place. Some combinations produce a copy regardless: `--bg` together with `--continue`, with a bare `--resume`, or with `--resume` followed by a name or a file path always starts a copy under a new session ID. Background sessions run without a terminal and are listed in agent view, which is in research preview.